After a server named `docs` began behaving oddly, Hana, a site reliability engineer, wanted Claude Code to stop acting through it while she investigated. She needed both the server's actions and its ready-made instruction packs switched off, without writing a separate rule for each.

One permission rule handles both. The server is an MCP (Model Context Protocol) server, its actions are tools, and its instruction packs are MCP skills. Hana runs `/permissions` in the terminal and adds this rule to `deny`:

```text
mcp__docs
```

With it in place, Claude Code blocks the skills and the tools of `docs` together. There is a gap she should know about: normal resource reads from the server remain allowed. Closing it means denying `ReadMcpResourceTool`, which blocks resource reads on every server, plus the supporting files of any skills she allows.